**I'm new to this story. Didn't Travelers roll Claude out to all 25,000 or so people at once in January 2026?**

No, the rollout came in stages. In January 2026, Travelers gave Claude assistants to nearly 10,000 people in four kinds of roles: engineers, data scientists, analysts and product owners. Access has since expanded, and Anthropic's case study on Travelers puts the later total at nearly 25,000 employees, describing the expansion as having had "meaningful impact." So the January 2026 date belongs to the first group of nearly 10,000, while the figure of nearly 25,000 describes the larger group that had access after the expansion.